# How to report a vulnerability in the Claude Security plugin

The Claude Security plugin for Claude Code, kept at `plugins/claude-security` in the anthropics/claude-plugins-official GitHub repository, uses a team of agents to scan a codebase for vulnerabilities. If you find a flaw in the plugin itself, its security policy sets out the following route.

**1. Check that the flaw is in the plugin's own code.** The policy counts a report as in scope when the vulnerability lies in the plugin's scripts, workflow, skills, agent definitions or hooks.

**2. Update first.** Security fixes land on the latest released version of the plugin, and no long-lived support branches exist. The policy therefore asks you to move to the newest version before you report.

**3. Gather the details.** Include as many of these as you can:

- the plugin version, which is recorded in `.claude-plugin/plugin.json`
- your platform and your Claude Code version
- steps that reproduce the problem
- the impact you believe the issue has

The request is to include what you can of these four items.

**4. Send the report privately.** Security issues go through Anthropic's responsible disclosure program. The current reporting channel and the safe-harbor terms are both published at https://www.anthropic.com/responsible-disclosure-policy, so look there for where to send the report.

**5. Keep it off the public tracker.** Although the plugin lives in a public GitHub repository, the policy says not to open a public GitHub issue for a security report.